**The `coding-agent` example in terraform-provider-anthropic**

`coding-agent` is one of the Claude Managed Agents examples in the GitHub repository anthropics/terraform-provider-anthropic, located at `examples/managed-agents/coding-agent`. Like the repository's other examples, it is a complete configuration that can be copied and run. It creates an agent with MCP servers, a vault, a skill, a memory store and a custom tool. The example's directory includes the `backend-conventions` skill, a `SKILL.md` file of house rules for a backend monorepo. Running `coding-agent` requires an API key or a profile for the target workspace.